**We have a standalone Claude Console organization, no parent. What's our Compliance API rate limit?**

It is 600 requests per minute. With no parent organization, the budget applies to your organization itself and is shared across its Admin API keys.

Where a parent organization exists, the 600 requests per minute belong to the parent: one budget covers every key under it, including Compliance Access Keys and the Admin API keys of all linked organizations. In either setup, all `/v1/compliance/*` endpoints draw on that budget, and exceeding it returns a 429 with type `rate_limit_error`. Some requests also count against an additional limit. If your integration needs a higher limit, contact your Anthropic representative.